**`input_transformations`: what it covers and where it sits**

`input_transformations` records two things: thinking blocks that the Claude API dropped, and invalid ones that it let through. When neither happened, the array is empty. You get it by sending the `thinking-binding-controls-2026-08-01` beta header to a model that supports thinking, such as `claude-haiku-5-5`, and it sits beside `usage`. In a stream, read it from the `message` object of the `message_start` event. A mid-stream fallback is the exception: the final `message_delta` event then carries the array that counts.